**My MCP tunnel page in claude.ai has no Connect tokens section**

*I'm new to this and was about to replace our tunnel's certificate authority for Claude Enterprise. Our tunnel was set up a while back, and its page doesn't have anything called Connect tokens. Is something broken?*

A missing **Connect tokens** section is one of the signs of a research preview tunnel. You can recognize such an MCP tunnel in claude.ai by any of these on its page:

* A **Beta** badge
* A **Beta token**
* No **Connect tokens** section

If your tunnel matches, hold off on the certificate authority (CA) replacement and read "Upgrading from research preview" first. That guidance comes before the CA replacement steps for any research preview tunnel you already have.